The SDK Key and SDK Secret of the Zoom Cobrowse SDK have opposite exposure rules. The SDK Key is public and safe on the client side, since it is embedded in the CDN URL and used as the JWT `app_key` claim. The SDK Secret is private: it signs JWTs and must never be exposed client-side. The zoom-cobrowse-sdk skill in the partner-built Zoom plugin marks this distinction as critical. The key is visible in the script URL:

```javascript
loadJs(`https://us01-zcb.zoom.us/static/resource/sdk/${ZOOM_SDK_KEY}/js/2.13.2`);
```